A student who finally understands why a planet trades speed for distance, after running Claude's interactive orbit visual, may want that insight in words. Asking Claude in the same chat to write up what clicked yields a paragraph ready to be edited into study notes. It is one of the ways to follow up on an inline visual from Claude.